# Reading a Managed Agents webhook payload

On Claude Platform, Anthropic can send an HTTPS POST to your endpoint whenever a Managed Agents resource, such as a session, changes state. The body of that request is a small JSON wrapper called the envelope:

```json
{
  "type": "event",
  "id": "whe_9d5c1f7e...",
  "created_at": "2026-03-18T14:05:22Z",
  "data": {
    "type": "session.status_idled",
    "id": "session_01XYZ...",
    "session_id": "session_01XYZ...",
    "organization_id": "8a3d2f1e-...",
    "workspace_id": "c7b0e4d9-..."
  }
}
```

Four fields sit at the top level: `type`, `id`, `created_at` and `data`. The first three describe the notification itself, and the nested `data` object describes what happened and to which resource.

Because `type` occurs at both levels, the two are easy to confuse. The outer one holds the value `"event"` and tells a handler nothing about what changed. The inner one, `data.type`, names the specific kind of event, here `session.status_idled`, and it is the field to branch on.

For a session event like this one, `data` has five members: `type`, `id`, `session_id`, `organization_id` and `workspace_id`. The payload is thin by design, carrying the event type and identifiers but no session contents, so the receiver fetches the resource to learn its current state.

In the example, `data.id` and `data.session_id` hold the same string, yet they are not equally good choices. The generic `data.id` is deprecated. Code should read the ID field named after the resource, which for a session is `data.session_id`.